`$client->beta->sessions->events->send()` sends events to a session in the Anthropic PHP SDK, under the client's `beta` namespace. It takes the session ID first and a named `events` array. A `user.message` event carries a `content` list of text blocks. Making this call while your own OpenTelemetry span is active connects it to your trace. Here `$session` is an existing session.

```php
$client->beta->sessions->events->send(
    $session->id,
    events: [
        [
            'type' => 'user.message',
            'content' => [['type' => 'text', 'text' => 'Summarize the open issues']],
        ],
    ],
);
```